Hana, a machine-learning engineer, configured Claude Code to fetch a large dataset automatically whenever a cloud session begins. The download is cut off at the ten-minute mark every time.

Her download runs as a SessionStart `command` hook, and in an Anthropic-hosted cloud environment Claude Code cancels such a hook after 600 seconds unless the hook entry sets `timeout`. That value is in seconds, so a `timeout` of `900` on the entry gives the command 15 minutes. The other route is to run the hook with `async: true`, because Claude Code doesn't enforce the timeout on a hook run that way. Cloud sessions are available on Pro, Max, Ultra, and Team plans, and for Enterprise users whose seat includes Claude Code.